**I'm new to prompt caching on the Claude API. Which part of my request should I try it on first?**

Start with your system prompt and tool definitions. Prompt caching reuses processing work only when content is identical between requests, and these two parts rarely change, which makes them excellent candidates. They are often where caching gives the most benefit.

To cache both, add a cache breakpoint in two places, on the last tool definition and on the system prompt block. The breakpoint is this field:

```json
"cache_control": {"type": "ephemeral"}
```

The content still has to reach the model's minimum length for caching, which is 4,096 tokens for Claude Haiku 4.5. That minimum is measured on the sum of what you're caching.